**How do I link a Safety Notice to the cases it's about, and will its text contain prompts or model output?**

Use `case_ids`. In Enterprise Frontier Safeguards (beta), a Safety Notice is a message from Anthropic, and `case_ids` holds the `id` of every Safety Case that it concerns:

```json
"case_ids": ["rvc_01Hq3Zt8KpWv5NcR2yLbXs7D"]
```

The list can name several Safety Cases. It can also be empty, which means the notice is about your organization as a whole, so your linking code needs a branch for that.

The `message` field carries the text of the request, warning or question, and it's at most 2,000 characters long. It never quotes a Transcript, which is the readable copy of a prompt and Claude's response.